The data freshness rules of Claude Platform's Usage and Cost Analytics API allow usage and cost to change after they are first reported. In a report by project or project tag (beta, header `analytics-usage-cost-2026-08-24`), these rules are the explanation whenever a past month's rows changed and the organization's total changed along with them. A second cause of changed rows exists: some usage from before December 15, 2026 (UTC) can move from one project to another. That kind of move does not alter the organization's total.